# Decision guide: should your MCP App widget use instance supersession?

Claude may call an MCP App's tool more than once in a conversation, which leaves several copies of the widget in place. Instance supersession keeps only the newest copy active: the server mints an election key, the copies share keys over `BroadcastChannel`, and earlier ones disable themselves. Four questions show whether the pattern fits.

**Does the widget represent a single piece of state?** A shopping cart and a dashboard are typical cases, since only the most recent instance should remain interactive. Supersession is intended for widgets of this kind.

**Is the basic app already built?** The pattern builds on a registered UI resource, a registered tool, and an `App` instance from `@modelcontextprotocol/ext-apps`. Without these, begin with the SDK Quickstart.

**Can the server put a key in the tool result?** The widget learns its key from the SDK's `toolresult` event, through which the host delivers the tool result that mounted the widget shortly after `connect()` resolves. The widget opens a `BroadcastChannel` and broadcasts its key only if that event contains one, so the tool handler has to return the key in the result's `structuredContent` payload.

**Can you accept an older copy sometimes becoming active again?** The election includes only the copies loaded at the time. Claude is able to unload a copy that sits far out of view, which means an older copy can become active again when the user scrolls back to it. Supersession does not guarantee that a superseded copy stays disabled for the rest of the conversation.